**Two kinds of credit on a Max plan**

Priya builds internal tools and subscribes to Claude Max. She reaches her weekly limit while working in Claude Code and assumes the monthly API credits included with her plan will cover the overflow. They don't.

What she needs are usage credits, the pay-as-you-go option that lets Pro, Max, and Ultra subscribers continue past their plan's limits at standard API rates. Usage credits are separate from the monthly API credits included with Max and Ultra plans, and monthly API credits don't apply to usage credits in Claude, Claude Code, or Claude Cowork.

To keep working in Claude Code past her limit, Priya goes to **Settings > Usage**, switches on the **Usage credits** toggle, clicks "Buy usage credits," chooses an amount, and clicks "Continue."